**Search and analysis with a personal Microsoft account**

Claude's Microsoft 365 connector, linked to a personal Microsoft account on a Free, Pro, Max or Ultra plan, reads three sources. In OneDrive, Claude analyzes files with no manual upload and consolidates information across documents. In Outlook email, it searches threads and filters messages by date, sender, subject and other criteria. In Outlook Calendar, it reviews attendee information and event content and analyzes scheduling patterns.